**Recognizing Claude Desktop's own MCP servers from a hook**

Among the MCP servers that Claude Desktop supplies itself are some that execute commands or take control of the computer. A Claude Code hook can see that a server is one of Desktop's own by looking at the server details it is given, because Desktop marks them there. The marker, which Claude Code 2.1.337 added to those details on December 4, 2026, is named `built_in`.